Time is short in the maintenance window at a customer-support software company. Its engineer is migrating self-hosted Claude Managed Agents on Google Kubernetes Engine (GKE), and two objects refused their patches. She considers running the next commands anyway, reasoning that the cluster would object if anything were unfinished.

Kubernetes makes no such check. In the move from Agent Sandbox `v1alpha1` to `v1beta1`, step 4 stores every object as `v1beta1`. Step 5 then patches `storedVersions` on the custom resource definitions so that `v1beta1` is recorded as the only stored version, and nothing verifies that the record is true. After `v1alpha1` is gone, an object that was missed can't be read or deleted.

She therefore finishes step 4 first. That means fixing the cause of both refused patches and repeating the cluster-wide patch loop until every line ends in `patched (no change)`. Step 5 comes after that.